Henrik looks after IT for a small architecture studio, and his locked-down laptop cannot run PowerShell. He still needs the IDs of two document labels before he can restrict the Claude for Office add-in.

There are two other places to find the GUID of a Microsoft Purview sensitivity label. One is the Purview compliance portal: when a label is opened for editing, its GUID is visible in the page URL. The other is Microsoft Graph Explorer, with this request:

```
GET /security/informationProtection/sensitivityLabels
```

Either route gives the value that the add-in's `access_policies` statements match with the `mip_label_guid` identifier. The access-policies command of the claude-for-msft-365-install plugin offers both as alternatives to its main method, the `Get-Label` command in the Purview compliance PowerShell module.